When Claude Code runs a scaffolding command for his web app, Lucas wants a note of which files are brand new and which vanished. His workaround tests every changed path for existence on disk, which can't tell a new file from an edited one.

Claude Code v2.1.335 or later separates them. A `PostToolUse` hook that receives `tool_response.bashEditDiff`, the record of what a Bash command changed in a Git repository, gets two arrays: `createdFiles` and `deletedFiles`. They list the paths in `changedFiles` that Claude Code can tell were created or deleted. Each field is absent when empty, so his script needs a fallback:

```bash
#!/bin/bash
jq '.tool_response.bashEditDiff | {new: (.createdFiles // []), gone: (.deletedFiles // [])}' >> scaffold.log
```

The record is best effort and in public beta, so Lucas should treat it as a review aid.